The weak-executor exception marks a case where an eval-driven Claude cost search should run a preflight on a multi-model topology, a team of models sharing one task. It applies when the executor, the model doing the work, is genuinely weak. An advisor is a model that guides the executor, and advisors pay off below the lead's tier. That payoff has a floor, so it does not extend downward without limit.